When the virtual machine that Claude Desktop on third-party (3P) runs for tasks won't start on managed Windows devices, a user rights policy is one possible cause. Find out whether Group Policy or mobile device management (MDM) assigns the **Log on as a service** right in the organization, because that assignment can block the start. Administrators should review it ahead of a Windows rollout.